**Decision guide: which Wingspan plugin component to use for a check**

Besides its connector, the Wingspan plugin for Claude has eight named components: checking-payments, connect, creating-draft-payables, finding-contractors, onboarding-contractors, outstanding, troubleshooting-connection and using-wingspan-tools. This guide covers three of them, each of which answers a narrow question about the connection or about contractor onboarding.

**Have you just installed the plugin or re-authorized it?** Run connect. These are two of the occasions it is meant for. It checks the connection to Wingspan and tells you who it is signed in as.

**Are you unsure whether Claude is reading the right Wingspan account?** The connect component serves here too, since confirming the account is its third stated use.

**Did a Wingspan tool return an authentication or permission error?** Choose troubleshooting-connection, the component for diagnosing Wingspan connection and permission problems.

**Did the tools come back with nothing at all?** That situation also belongs to troubleshooting-connection. Its description names tools that report nothing as a case for diagnosis, alongside explicit errors.

**Do you want to know which contractors still lack one onboarding item?** Run outstanding with the name of that requirement. The examples given for it are a W-9, a certificate of insurance and a background check. The result is a list of the contractors who still have the named requirement outstanding.

The word "outstanding" can mislead, because it is also used of money. The component with that name concerns onboarding requirements for contractors, taken one named requirement at a time.